# Troubleshooting: Hybrid Search Puts the Wrong Section First

**Applies to:** retrieval pipelines that use hybrid search, meaning a vector index and a BM25 index whose results are merged, such as the one built in the Claude Academy course "Claude with Amazon Bedrock".

**Symptom.** The results are related to the question, but the order is off. A user asks, "What did the eng team do with INC-2023-Q4-011?" and the cybersecurity section might come back first, even though the software engineering section is more relevant to that specific query.

**When it tends to happen.** Hybrid retrieval can return imperfectly ordered results when a query uses specific terms or abbreviations. The query above has both: the incident identifier INC-2023-Q4-011 and the abbreviation "eng team". Other sections mention the incident too, while the question is about what the engineering team did.

**Fix.** Add LLM-based re-ranking. This is a post-processing step that runs once the vector and BM25 results have been merged. The merged search results are sent to Claude, and Claude reorders them according to their relevance to the user's question. The hybrid search and the merge run as before.

**How to check the fix.** Run the same query again with the re-ranker in place. More relevant results should appear at the top. Claude can identify that a query about the engineering team should prioritize the software engineering section over sections that merely mention the incident.

**Side effect to expect.** Searches take longer, because the retriever now waits for Claude's response.